**Adding a runtime or database client for Claude Tag**

When Claude needs a tool that isn't preinstalled, the right location for the install commands depends on how widely the tool is needed. If only one repository requires it, write the commands into that repository's `CLAUDE.md` file. If all sessions in a channel require it, an admin adds them to the setup script of the environment those sessions use. Both options extend the standard toolset of the isolated sandbox in which Claude Tag runs each session.